**Eventually consistent cancellation in the MCP Tasks Extension**

"Eventually consistent" is how the Model Context Protocol (MCP) Tasks Extension (SEP-2663, created 2026-04-27) describes the processing of `tasks/cancel`, the request that a client sends to cancel an asynchronous task. The term means that the server's acknowledgement and the task's observable status need not change together. After the acknowledgement, the status MAY still be `working` or some other non-terminal status. The task MAY also reach a terminal status other than `cancelled` when the work finished before the cancellation could take effect.